**`display_name` in Update Bundle**

`display_name` is an optional string in the body of the Claude API's beta Claude Tag Update Bundle endpoint, and it sets the Bundle's name. The value has to be a single line, must not be blank, and may be up to 200 bytes in UTF-8. Another Bundle can have the same name. A Bundle is a named set of access that Claude can use in a Slack channel or workspace.

```json
{ "display_name": "Release team" }
```